Anthropic's forward deployed engineering (FDE) team asks, before scoping any agent, whether another solution would handle the work better. If an existing Claude product already covers the task, the team suggests starting there. It also notes that other tools often fit better than an agent: an ML (machine learning) model for prediction, an OR (operations research) solver for optimization, plain code for fully deterministic workflows, and a single API call for a one-pass classification or summarization task.